A scheduler for an aquarium's exhibit-kiosk agents saved only session IDs in its database. When the time comes to hand a running agent a fresh GitHub token, the update call asks for an identifier of the mounted repo, which nobody stored.

Each `github_repository` resource in a Claude Managed Agents session has its own `id`, and it is available from two places. It is returned when the session is created, and `resources.list()` returns it as well. The scheduler can look it up now with `resources.list()`, and save it at creation time for future sessions.

With the `id` in hand, the TypeScript SDK call that rotates the token is:

```ts
await client.beta.sessions.resources.update(resource_id, {
  session_id,
  authorization_token,
});
```

The resource `id` is the first argument, while the session ID and the new GitHub Personal Access Token go in the object. Changing which repositories are mounted still requires a new session.